**Q: I've practiced for twenty years, but I could still misremember a threshold. If I give the corporate-legal setup a wrong number or citation, does it get written in as is?**

The cold-start-interview skill in Anthropic's corporate-legal plugin tells Claude to check first, where the fact is something it can sanity-check. This covers rule citations, statute numbers, case names, deadlines, thresholds, jurisdictions and registration numbers. If your answer conflicts with Claude's understanding or with something you pasted, Claude is to surface it: "You said the threshold is X; my understanding is Y — can you confirm which goes in the profile? `[premise flagged — verify]`" The skill's reason is that a wrong fact written into CLAUDE.md, the plugin's configuration file, propagates into every future output.